**Working out what took effect around the moment of a pause**

During an incident review, you want to know whether an agent's final actions landed. Check the systems themselves. For a queued shell command or file write, stop the sandbox and verify the outcome, since a worker on a self-hosted Claude Managed Agents server may have started it while the agent was still `pausing`. For an MCP or custom tool call, shut down your application and consult that tool's records, because a call already in flight can complete. In both cases, the session history may label the call as interrupted even though it ran.